**Test setup or activation: the closing step of the connection**

**Test setup** in the Claude Console and activation through the Admin API are the two ways to finish connecting a customer's bucket for Enterprise Frontier Safeguards (EFS) on Claude Platform. Either one comes after the customer confirms that they ran the setup. Activation works as it would for your organization's own bucket. With Google Cloud Storage, let 10 minutes pass before either action so that the grants take effect.